A solutions engineer has a conference talk on Tuesday and a customer meeting on Thursday, and each needs its own version of the product demonstration. Jess Yan, Claude Managed Agents product manager, lists a demo building agent among those she built on Managed Agents in "Product development in the agentic era." The agent has access to three kinds of material: demo GitHub repos, branding assets and an event deck. With them it turns prebuilt templates into a polished demo tailored to the relevant audience, such as a conference or a customer meeting. She builds agents like this by loading the Managed Agents skill in Claude Code and outlining a quick sketch of what she wants.